A customer support triage service stops offering its stronger model once a ticket has used up its allowance. Now and then, the request sent right after the cutoff fails with a 400 `invalid_request_error`.

The service uses the advisor tool (Claude Messages API, beta header `advisor-tool-2026-03-01`), which lets an executor model consult an advisor model. The failures happen when the previous response ended with `stop_reason: "pause_turn"` while an advisor call was pending. That response holds a `server_tool_use` block with no matching `advisor_tool_result`. If the resume request leaves the advisor out of `tools`, the pending block has no tool definition to run against, and the API rejects the request.

The cutoff logic should look for a pending call before removing anything. Whenever one exists, the advisor tool stays in the request, and removal waits until the call has its result.